A contributor to the Model Context Protocol (MCP) can work upward from Contributor to Member, Maintainer and Core Maintainer, but one role cannot be reached by climbing. That role carries ultimate authority over the project's direction and governance, is held for life, and is kept for the project's founders. It passes to someone else only by succession, when needed. SEP-2148, the MCP Contributor Ladder (Process type, created 2026-01-15, status Final), calls this position Lead Maintainer.